A freelancer who built an ordering bot for a neighborhood bakery is writing handover notes for the owner. Her draft says "sign in to the Anthropic Console at console.anthropic.com," but her browser keeps landing on a different address with a different name.

The notes should say Claude Console and platform.claude.com. On September 16, 2025, the Anthropic Console was renamed the Claude Console, and platform.claude.com became its address. The announcement set a transition period: the Console was to be reachable at both URLs until January 12, 2026, after which console.anthropic.com would redirect automatically to platform.claude.com. That redirect took effect on January 12, 2026, which explains what the freelancer sees. The bakery owner would still arrive through the older link, but writing platform.claude.com in the handover matches the address the browser ends up showing.